Sellers on a marketplace for small subscription-software businesses want a downloadable valuation workbook for their listing, built with the marketplace's own discounted cash flow (DCF) method.

Two Agent Skills can share the job: Anthropic's pre-built `xlsx` Skill for Excel and a custom Skill holding the DCF method. Upload the custom one first, because its ID is needed as `skill_id`. Then list both in one request, along with the code execution tool that Skills require. In the Python SDK:

```python
import anthropic
from anthropic.lib import files_from_dir

client = anthropic.Anthropic()

dcf_skill_id = client.skills.create(
    files=files_from_dir("/path/to/dcf_skill"),
).id

response = client.messages.create(
    model="claude-opus-5-6",
    max_tokens=4096,
    container={
        "skills": [
            {"type": "anthropic", "skill_id": "xlsx", "version": "latest"},
            {"type": "custom", "skill_id": dcf_skill_id, "version": "latest"},
        ]
    },
    messages=[
        {"role": "user", "content": "Build a DCF valuation model for a SaaS company"}
    ],
    tools=[{"type": "code_execution_20250825", "name": "code_execution"}],
)
```

In production, replace `"latest"` with pinned versions so that updates do not alter deployed behavior.